# Claude Code on an indirect path to the model

When Claude Code reaches a model through a proxy or an LLM gateway, several stages of a session depend on that intermediary, and an environment variable set to `1` adjusts each one.

The first stage is startup. The proxy address comes from `HTTPS_PROXY` or `https_proxy`, and it is sometimes written as a plain `host:port`. With `CLAUDE_CODE_DISABLE_PROXY_SCHEME_REPAIR`, Claude Code stops at startup on such a value even when it was started with no terminal. The variable exists from Claude Code v2.1.327 and has no effect in project or local settings.

The second stage is the request. Claude Code can send the structured-output field `output_config.format` together with a paired `anthropic-beta` value, and a gateway's upstream may reject the two. `CLAUDE_CODE_DISABLE_STRUCTURED_OUTPUTS`, from v2.1.288, withholds them. It is narrower than `CLAUDE_CODE_DISABLE_EXPERIMENTAL_BETAS`, because the other pre-release capabilities that the broader variable turns off remain on.

The third stage is the streamed response. Claude Code has a check that fails the response when the name of a stream event is damaged or missing. `CLAUDE_CODE_DISABLE_STREAM_DAMAGE_CHECK`, from v2.1.337, turns the check off, and the cost is that a tool call can then run on incomplete input.

The fourth stage is context management. A gateway alias may be a model ID that Claude Code doesn't recognize, so Claude Code assumes a context window for it and compacts at that size. Two variables address a wrong assumption. `CLAUDE_CODE_DISABLE_UNKNOWN_MODEL_WINDOW_ENFORCEMENT`, from v2.1.223, skips this proactive auto-compaction. `CLAUDE_CODE_MAX_CONTEXT_TOKENS` is the alternative that corrects the assumed window.